A platform engineer, Kofi, keeps the team's sign-off rules on a wiki page: two people for changes to billing code, a lighter touch for documentation. Authors forget the page and message him to ask whose approval is still missing.

Claude Approvals, a Claude Ship agent in public beta on Team and Enterprise plans, replaces that routine. It is a check that tests GitHub pull requests against an approval policy and reports who still has to approve. Kofi writes the policy file, `.claude/approvals.yml`. It can set how many people have to approve changes to a path, and where Claude can post an approving review.

He should begin in observe mode, where the check reports what the policy would decide; that mode is billed. The check blocks a merge only where he makes it a required check in GitHub, and normally not in observe mode.